A verified firm's firmware-audit dashboard began showing broken result cards after an engineer changed the model from Claude Mythos 5 to Claude Mythos 5.1. The code displays whatever comes back and has never asked why a response ended.

That shortcut was safe on the older model. Claude Mythos 5, which succeeded the invitation-only `claude-mythos-preview`, ran no safety classifiers, so `stop_reason: "refusal"` does not occur on it.

Its successor behaves differently. Claude Mythos 5.1 (`claude-mythos-5-1`) runs safeguards that depend on the organization's access program, and a response can end with:

```json
{"stop_reason": "refusal"}
```

Code that calls Claude Mythos 5.1 must handle this case. The dashboard should inspect `stop_reason` on each response and, when the value is `refusal`, mark the audit item as declined instead of rendering it as a finished analysis.